An engineer runs the operations dashboard for a logistics company whose routing assistants are built on Claude Managed Agents. A scheduled job asks the API every minute whether anything has happened to the environments and memory stores that those agents use. Most of the calls come back with nothing new, and real changes show up on the dashboard late.

Webhooks for Claude Managed Agents remove the need for that loop. A webhook delivers an event to the application, so the application does not have to keep asking. As of July 22, 2026, webhook coverage includes the lifecycle of both resources: there are four event types in the `environment.*` family and three in the `memory_store.*` family. The engineer can have the dashboard react to those seven lifecycle event types as they arrive and retire the polling job.